Chidi, a corporate associate, has just installed a large bundle of legal AI tools and sees agents, skills, profiles and connectors all at once. He wants to know which piece to touch first.

The README of Claude for Legal (anthropics/claude-for-legal) points to the agents. Each agent is named for the workflow it runs, and the README calls agents the most common surface. Its advice comes in two steps. First, start with the agents that match one's work. For Chidi that could be Board Consent Drafter, which drafts unanimous written consents in house format with precedent search and runs with `/corporate-legal:written-consent`. Second, tune three things to how the team operates: the underlying skill, the practice profile (the `CLAUDE.md` file that every skill reads from) and the connectors to outside systems.